Finance analyst Dong-hyun groups Claude spending by the labels his company puts on workspaces. A label seems to have vanished from one of them, and he hopes a change history will tell him which one.

The Compliance API activity feed (`GET /v1/compliance/activities`) can answer only part of that. A `platform_workspace_updated` activity may hold an entry in `updates` whose `type` is `tag_count`. For that type, `previous_value` and `current_value` contain the number of tags, written as a decimal string:

```json
{"type": "tag_count", "previous_value": "4", "current_value": "3"}
```

This entry shows that the workspace went from four tags to three, while the activity's `workspace_id` and `actor` identify the workspace and who acted. Tag keys and values are never recorded, so the entry cannot name the missing tag. Dong-hyun's next step is to ask the person shown in `actor`.